A committed `.terraform.lock.hcl` pins the release of the Anthropic Terraform provider. `terraform init` picks the newest release and records it in this file, and committing the file makes every machine use that same release. The pin lasts until you run:

```bash
terraform init -upgrade
```